**A Slack draft appeared with no approval step**

Devon, a store manager, asked Claude in a chat on his computer to word a shift announcement for Slack. He wasn't in Auto mode, but the draft turned up in his Slack with no prompt, and he worried that the team had already received it.

Nothing was sent. Claude Desktop v20.12914.0 (2026-12-31) changed Slack drafts in chats and tasks on the user's computer for third-party (3P) deployments. Outside Auto mode, Claude saves a draft in the user's own Slack without asking. Sending a message still asks.

If Devon's company wants approval for drafts as well, the administrator sets the tool `slack_send_message_draft` to `ask` in `toolPolicy`. Claude then asks before saving a draft.